A platform engineer at a freight company is told, "We get Claude through AWS, so set up the coding assistant for everyone." He finds several similar environment variables and can't tell which one applies.

Claude Code has two distinct AWS routes, and the purchase decides between them. If the company uses Claude models from the Amazon Bedrock model catalog, the route is Amazon Bedrock, and he sets `CLAUDE_CODE_USE_BEDROCK`. The Mantle endpoint, selected with `CLAUDE_CODE_USE_MANTLE`, has the same feature availability as Bedrock. If the company instead bought Claude through AWS Marketplace but calls the Anthropic API, the route is Claude Platform on AWS, and the variable is `CLAUDE_CODE_USE_ANTHROPIC_AWS`. The distinction affects features: web search in the Claude Code CLI works on Claude Platform on AWS and not on Bedrock, while Claude Code GitHub Actions works on Bedrock and not on Claude Platform on AWS.